**A coworker's screenshot of Claude's "Add custom connector" dialog shows "OAuth", but mine says "Sign in now". Is one of us on the wrong screen? And what goes in the URL box?**

You're both in the right place. The **Add custom connector** dialog, where you connect Claude to a remote Model Context Protocol (MCP) server that isn't in the Connectors Directory, has more than one form, and the forms name some authentication settings differently. **OAuth** and **Sign in now** are two labels for one option, so use whichever name your dialog shows.

For the URL, enter the HTTPS address where the remote server accepts MCP requests, for example:

```
https://mcp.example.com/mcp
```